To tell the Claude API which registered external OIDC identity provider to archive, place that federation issuer's ID in the URL. With the example ID `fdis_01SDCCSbTxrXDpWc1phhtcfK`, the request line becomes:

```
POST /v1/organizations/federation_issuers/fdis_01SDCCSbTxrXDpWc1phhtcfK/archive
```

That segment of the path is the string parameter `federation_issuer_id`, and the beta Archive Federation Issuer endpoint has no other path parameter. The request needs an OAuth access token with the `org:admin` scope.